**`/regulatory-legal:comments`**

`/regulatory-legal:comments` is the skill in Anthropic's claude-for-legal regulatory-legal plugin that tracks NPRM comment periods. An NPRM is a proposed rule, which comes with a window for filing comments. The skill covers three things: which comment periods are open, what their deadlines are, and a decision log on whether to file a comment.